**"Plan first, don't edit yet"**

When a user says this halfway through a coding session, the harness needs new instructions and fewer callable tools. Claude Mythos 5.2 and the other preserved thinking models tie each reasoning block to the system prompt, tool set and messages that preceded it, so overwriting the prompt or the tool list on mode entry breaks that tie. Put the planning rules in a new message at the end of the conversation, withdraw the editing tools with `tool_removal`, and re-offer them afterwards with `tool_addition`.